The prompt audit, run in Claude Code as `/claude-api prompt-audit`, reports prompt text and request code written for a different model. Anthropic tested it on a support-desk evaluation covering the migration from Claude Sonnet 4.6 to Claude Sonnet 5. In that test, the audit lowered the cost per ticket while accuracy held at the same level.